DrugBank is a plugin listed in the Claude marketplace. It brings Biopharma OS, DrugBank's biopharma intelligence product, into Claude so that a user can evaluate drugs, targets and pipelines without leaving the assistant. The listing sums up the plugin as "decision-ready biopharma intelligence for drug, target, and pipeline evaluation." That description is the listing's own wording, and the plugin is added through the listing's Add to Claude link.